An escape-room company streams hints from a C# service and is weighing a move to PHP. Some hints break off midway with `stop_reason: "refusal"` and no second model steps in, and the lead developer hopes that changing language will fix it.

It won't. Two streaming rules of the client-side fallback middleware (beta) are identical in Python, Go, PHP, TypeScript, C#, Java and Ruby. A refusal that has a credit token gets a retry on the next listed model. A refusal that has no token and comes after output has started goes back to the calling code, with no retry.

Tokens depend on the `fallback-credit-2026-07-01` beta. Go and PHP always send it. In C#, it is the default of the `betas` option, and an empty list means that refusals have no token. In either language, the service still needs its own handling for tokenless refusals partway through.